Streaming in the Messages API, turned on with `"stream": true`, works with all Claude models. Its status is stable on the Claude API, Amazon Bedrock, Claude Platform on AWS, Claude Models on Google Cloud (Anthropic managed), Claude Models on Google Cloud (Google managed) and Microsoft Foundry. Amazon Bedrock's `bedrock-runtime` endpoint offers it for all models too, with one caveat: that endpoint does not stream plain server-sent events.